Placement of a `system.message` event, which appends system context in Claude Managed Agents, is restricted while a session is idle with `stop_reason: requires_action`, meaning blocked on `user.custom_tool_result` or `user.tool_confirmation`. In that state the event is accepted only when it trails a tool result event in the same request. Sent alone, or together with a `user.message`, it is rejected until the pending tool events are resolved. Async tools are the exception: with them, the `system.message` may also follow a `user.message` within one request.